Three weeks after clicking submit, an operations engineer at an architecture firm still has no answer from Anthropic. The vendor of the firm's Claude-based drawing review tool had asked for the application. She remembers a message at the end saying that the organization wasn't eligible yet, which she took for a temporary notice.

That message means no review is under way. When an application for Enterprise Frontier Safeguards (EFS, in beta) is submitted from a vendor's link, its page in the Verification Portal, Anthropic's site for applying to programs, shows **In review**. If a message appears instead saying that the organization isn't eligible yet, the portal did not send the application, and no decision will follow.

The check belongs right after submission: she looks at the application's page for **In review** before telling the vendor or her team that the firm is waiting on Anthropic.